Grace works at a school's technology office on a Windows PC. She pasted the folder location of a compiled Go weather program straight from File Explorer into Claude for Desktop's settings file, single backslashes and all, and added `weather` at the end.

Two corrections are needed. The program is an MCP server (Model Context Protocol, the standard Claude for Desktop uses to connect to tools), and its path lives in the JSON file `claude_desktop_config.json`. On Windows, that path must be written with double backslashes (`\\`) or with forward slashes (`/`), and the binary's name must include the `.exe` extension:

```json
{
  "mcpServers": {
    "weather": {
      "command": "C:\\ABSOLUTE\\PATH\\TO\\PARENT\\FOLDER\\weather\\weather.exe"
    }
  }
}
```

The path also has to be absolute. Running `cd` in Command Prompt from the project directory prints it. Grace finds the file at `$env:AppData\Claude\claude_desktop_config.json`, and she restarts Claude for Desktop once it is saved.